An agent tidying a game studio's asset folders went silent after the PHP worker restarted. The worker had reconnected and skipped every old event, yet nothing further happened.

A likely explanation is a tool call that paused for approval before the restart. In Claude Managed Agents, an `agent.tool_use` or `agent.mcp_tool_use` event whose `evaluatedPermission` is `'ask'` waits for your decision, and reconnecting does not remove the need to answer. While listing past events, look for any `ask` that has no confirmation and no result, and answer it just as you answer live ones. The PHP SDK sends the answer as a tool confirmation whose `result` is `'allow'` or `'deny'`:

```php
use Anthropic\Beta\Sessions\Events\ManagedAgentsUserToolConfirmationEventParams;

$client->beta->sessions->events->send(
    $session->id,
    events: [
        ManagedAgentsUserToolConfirmationEventParams::with(
            result: approve($event) ? 'allow' : 'deny',
            toolUseID: $event->id,
        ),
    ],
);
```

You write `approve()` yourself: it asks a person or applies your own rule, and it denies when the run is unattended.